In a Jupyter notebook, a teaching assistant prepares C exercises and wants two things from one call: output that appears gradually, and an automatic second try on another model if the first declines.

Server-side fallback on the Claude API covers the second try, and it works in a stream. The feature is in beta, so the Python SDK request goes through the beta Messages method with three additions to the usual `model`, `max_tokens` and `messages`:

```python
client = anthropic.Anthropic()

stream = client.beta.messages.create(
    model="claude-opus-5-6",
    max_tokens=1024,
    fallbacks="default",
    messages=[
        {"role": "user", "content": "How do I prevent buffer overflows in C?"},
    ],
    betas=["server-side-fallback-2026-07-01"],
    stream=True,
)
```

Here `fallbacks="default"` turns on the retry, `betas` carries the beta header, and `stream=True` returns events to loop over. If the final stop reason is `refusal`, no model answered and the text is discarded.